Fatima, who manages a community radio schedule, replaced her Discord bot token and tightened its access rules in the same sitting. The new rules worked at once, but the new token seemed to be ignored.

The two files behave differently in the Discord channel plugin for Claude Code, from Anthropic's `claude-plugins-official` repository. Its server reads `.env`, which holds the token, only once at boot. A token change therefore needs a session restart or this command:

```
/reload-plugins
```

The `/discord:configure` skill tells Claude to say so after saving a token. The file `access.json`, which holds the policy on who may reach the bot, is re-read on every inbound message. Changes made with `/discord:access` take effect immediately, with no restart, which explains what Fatima saw.